Replacing a response is possible only once a response exists, and replacing a request makes sense only while it is still unsent. An Anthropic SDK middleware, a function that wraps each HTTP request, covers both moments. It examines or swaps the request in its earlier lines and examines or swaps the response in its later lines. The boundary between the two parts is the call to the next handler, for example `next(request)` in TypeScript, `next(req)` in Go, or `call_next(request)` in Python.